**Q: Why would KPMG want automated misuse review? Couldn't its staff just check AI usage by hand?**

Todd Lohr, KPMG US Vice Chair and Head of Client Technology & Innovation, argued that manual checking can't keep up. In a November 23, 2026 interview with Anthropic, he said that as AI becomes more powerful and autonomous, organizations need to identify potential misuse, emerging risks, and unintended outcomes "at a scale that manual processes simply can't support." He was describing the automated misuse review in Anthropic's Enterprise Frontier Safeguards. According to Lohr, it helps provide an additional layer of oversight by continuously evaluating how AI systems are being used and flagging signs of serious misuse, which KPMG's own team then reviews.